**Connection failed (Claude Console, CMEK)**

**Connection failed** is how the Claude Console reports that the check on a customer-managed encryption key (CMEK) did not pass. The check is not particular to the Console. **Verify** there, **Add** on claude.ai and the Admin API's validate call each run the very same one. To resolve a failure, look through the causes for the service that holds your key: AWS KMS, Google Cloud KMS or Azure Key Vault.